The glean_run skill is one of six skills in the Glean plugin for Claude. Its function is to discover Glean skills for enterprise app tasks and to run them. The name is written with an underscore, which sets it apart from the plugin's hyphenated skill names such as catch-up and find-expert.